Developers who want Claude's help connecting to The Despatch Company's shipping API can look in the Claude plugin marketplace for a guide built for that purpose. The plugin is named Voila API, after the API it documents. The marketplace listing calls it a "definitive integration guide," which is the listing's own description of the plugin.